Friday releases at a fitness-class booking app depend on someone remembering to push Claude Managed Agents changes from a laptop. The team wants its build pipeline to do this, with a preview during code review.

`ant apply` from the Anthropic CLI (`ant` 2.18.0 or later) fits in two pipeline steps:

```sh
# on pull requests
ant apply --dry-run agents environments

# only on push to the default branch
ant apply --yes agents environments
```

The dry run prints the plan and changes nothing. The `--yes` flag signals approval, and on the default branch the merge is that approval. Afterwards the job commits `claude-lock.json`, the file that records each resource's ID.

Both steps run from the directory holding `claude-lock.json`, normally the repo root. They name the resource directories the project has, here `agents` and `environments`. Passing `.` would also apply look-alike files elsewhere in the repository.